A pottery studio's class-promotion app produces a three-slide deck, and owners often want one more slide afterward. The Go developer's first attempt at revisions starts a fresh conversation containing only the new instruction and no tools.

Editing an Agent Skill's earlier output works as a continued conversation. In the Anthropic Go SDK, `Messages` holds three entries in order: the first user message, the earlier reply converted by `response.ToParam()`, and the new user message. `Tools` declares the same code execution tool as before, since skills need one.

```go
// fields of the follow-up anthropic.MessageNewParams
Tools: []anthropic.ToolUnionParam{
    {OfCodeExecutionTool20260521: &anthropic.CodeExecutionTool20260521Param{}},
},
Messages: []anthropic.MessageParam{
    anthropic.NewUserMessage(anthropic.NewTextBlock("Create a 3-slide presentation on wheel-throwing classes")),
    response.ToParam(),
    anthropic.NewUserMessage(anthropic.NewTextBlock("Add a fourth slide")),
},
```

`ToParam()` turns a `Message` response into a `MessageParam` for history. The follow-up's `Container` uses `OfContainers` with the same `Skills`, plus the `ID` from `response.Container.ID` when that value is not empty.